**Q: Mixed fleet: Macs, Ubuntu boxes, some Windows. What has to be installed for Claude Code's Bash sandboxing?**

It depends on the platform. Bash sandboxing is the Claude Code feature in which the operating system limits where Claude's shell commands can write and which servers they can reach.

- **macOS:** nothing to install.
- **Linux and WSL2:** install two packages, `bubblewrap` and `socat`. On your Ubuntu machines, also check whether you need an AppArmor profile for bubblewrap.
- **Windows:** Bash sandboxing runs only in WSL2, not on native Windows. Developers who move to WSL2 need the same `bubblewrap` and `socat` packages there.

If you plan to require sandboxing through managed settings, get this preparation done before you deploy the policy.